To produce the changes in a code modernization, Anthropic's forward deployed engineers describe splitting the job into many smaller subagent workstreams that run in parallel. A custom Claude Code dynamic workflow does the distributing. Its design follows from the required end state (the target), the conditions each change must satisfy (the certificate) and the route by which certified changes reach production (the promotion policy). In "How to prepare for AI-driven code modernization projects," published September 23, 2026, this custom piece is called the agentic workflow.